A baseline score of roughly 95% or more leaves an eval for a Claude API application unable to tell strong variants apart. Anyone who iterates on prompts or settings against that eval (a hillclimb) should expect the changes to show up mainly in cost or latency, since quality scores have almost nowhere to go. Those gains still have value, provided the user is told to expect them before the work begins. Claude Platform's eval health checklist covers this situation under difficulty headroom.